A paraplanner named Luis is checking a review document for a newly signed household. The estate system was reachable, yet it had no record of the family. He wants to know whether that part of the document is finished or still waiting on data.

It is finished. In the pre-meeting skill of Anthropic's Claude for Financial Advisors plugin, a `source-extract` subagent (a helper that reads one connected system) returns `NOTHING FOUND` when the system was reached, searched, and holds nothing for the household. The skill treats that as an answer and uses this wording:

```
Nothing found in [system] for [household] — searched [what the read reports it searched]
```

A "— pending" marker is never used here, because it says that data is still to come. A candidate question is never used either, because it says that the read found someone else.